**Stopping and undoing a wrong turn in Claude Code**

If Claude begins working toward the wrong goal, continuing only wastes tokens, so interrupt it early. Halting Claude on the spot takes one press of Escape. Returning your code and the conversation to an earlier checkpoint can be done in two ways in Claude Code: tap Escape twice, or run the `/rewind` command.